**Q: I've always estimated that a million Claude tokens holds about 750,000 words. Can I use that to size inputs for Claude Opus 5.6's 1M window?**

That estimate would overshoot. About 750k words per 1M tokens applies to models that came before Claude Opus 4.7. Opus 4.7 introduced the current tokenizer, on which 1M tokens is roughly 555k words, or about 2.5M Unicode characters. For the 1M-token context window of Claude Opus 5.6, plan with the 555k-word or 2.5M-character figure. Both numbers are approximations, so treat them as rough sizing guides and not exact limits.